**New to Claude here. I left Model Improvement turned on because I don't mind helping out, but I assume that means my Incognito chats get used for training as well?**

They don't. On Claude's consumer plans (Free, Pro and Max), Incognito chats are not used to improve Claude, even if you have enabled Model Improvement in your Privacy Settings. Model Improvement is the setting that allows Anthropic to use your chats or coding sessions to improve Claude, and Incognito chats are an exception to it. You can leave the setting on and still start an Incognito chat for a conversation you want kept out of model training, with no need to change Privacy Settings first.